Whether to retry after a 500 Internal Server Error from the Compliance API cannot be settled from the status code alone. Retry logic that treats every 500 the same way skips a check that belongs before the retry. The deciding information is in the headers of the failed response, and the header to read is `x-should-retry`.